**Q: Which Claude API reference do I read: Messages or Managed Agents? Not sure what each covers.**

It depends on what you're building. For direct model interactions, where your code sends messages to Claude with `POST /v1/messages`, use the Messages API reference at `https://platform.claude.com/docs/en/api/messages/create`, which is the complete specification.

For managed agent infrastructure, use the Claude Managed Agents reference at `https://platform.claude.com/docs/en/managed-agents/sessions`. It covers three sets of endpoints, all in beta. Agents (`POST /v1/agents`) defines reusable, versioned agent configurations. Sessions (`POST /v1/sessions`) runs stateful agent sessions in managed cloud sandboxes. Environments (`POST /v1/environments`) configures the sandbox templates for those sessions.